**Q: Computer use means letting the model operate a screen, right? Which version of that tool should I build on if Claude Fable 5.2 is my target?**

Build on the `computer_toolset_20260801` toolset. That is how Claude Fable 5.2 and Claude Mythos 5.2 support computer use. Older examples may declare the earlier `computer_20251124` tool instead. Sending that declaration to either 5.2 model gets a 400 `invalid_request_error` on every platform except Amazon Bedrock.

Claude Fable 5.1 is more permissive, which explains why both forms are in circulation. It takes the `computer_toolset_20260801` toolset, and it also takes `computer_20251124` when the request carries the `computer-use-2025-11-24` beta header. Because the toolset works on Claude Fable 5.1 as well as the 5.2 models, code written against it doesn't hit this error when you change models.